**How much input did the request really carry?**

An engineer reviewing spending and rate limits for a Claude API service needs the true input size of each call. Once prompt caching is working, the `input_tokens` field typically shows much less than was sent, because it covers only the part after the final cache breakpoint. Cached reads and new cache writes are reported separately, so they have to be added back in. The resulting figure is the total input:

```text
total_input_tokens = cache_read_input_tokens + cache_creation_input_tokens + input_tokens
```